**Is embedding my schema a one-time job?**

*I loaded our table names into a vector database once for our Claude SQL assistant, and I assumed I was done.*

It needs upkeep. In RAG-based Text to SQL, a vector database of schema embeddings is searched to decide which tables and columns appear in Claude's prompt. The Claude Cookbook guide "Text to SQL with Claude" (September 23, 2024) recommends setting up a system that updates the vector database when schemas change, so that it stays current with the real database.

The guide also suggests trying **context-aware embeddings**, which embed table relationships and usage patterns along with the table names to improve search relevance. Its own Python example embeds only short strings of the form `Table: employees, Column: salary, Type: REAL`, and the richer embeddings are a next step to explore.